`startShareScreen()` and `stopShareScreen()` start and stop screen sharing in the Zoom Meeting SDK Web Component View. `startCloudRecording()` and `stopCloudRecording()` do the same for cloud recording. `rename()` changes a user's name, taking the user ID and then the new name. The partner-built Zoom plugin in anthropics/knowledge-work-plugins awaits all five methods in its examples.

```javascript
await client.startShareScreen();
await client.stopShareScreen();

await client.startCloudRecording();
await client.stopCloudRecording();

await client.rename(userId, 'New Name');
```